Explicit opt-in from the developer is the only way to turn on functionality that lies outside the core Model Context Protocol (MCP). Reaching Stable status does not switch such a feature on automatically, and neither does being in Beta or Experimental. Whether the feature is OAuth Client Credentials (Stable) or MCP Tasks (Beta), it stays disabled until the developer enables it, because off by default is the rule for every MCP extension.